A moving company's quoting tool pastes its packing-estimate instructions into every conversation by hand, and the developer would like the agent to carry that know-how from the moment it is defined. Claude Managed Agents (beta, header `managed-agents-2026-04-01`) does this with skills, which are reusable, filesystem-based bundles of domain expertise.

Skills are attached when the agent is created, in its `skills` array (`Skills` in the C# and Go SDKs). Every entry gives a `type` and a `skill_id`, and may also give a `version`. In Python, with the packing instructions already uploaded as a custom skill:

```python
agent = client.beta.agents.create(
    name="Move Estimator",
    model="claude-opus-5-6",
    system="You prepare moving quotes.",
    skills=[
        {
            "type": "custom",
            "skill_id": "skill_01AbCdEfGhIjKlMnOpQrStUv",
            "version": "latest",
        },
    ],
)
```

The `version` line could be dropped here, since it is the one optional field of the three.